Guessing where an ERP (enterprise resource planning) system keeps a part's revision is ruled out. The item master might hold it in a named field or in an item-ID suffix that follows a pattern, or the ERP might not hold it at all, and the profile records which under `### ERP scope`. If that setting is absent, Claude is to report that the location is not set and that the ERP could not be used in the check. The `supplier-quote-request` skill in Claude for Manufacturing sets this rule.